**We're taking a workspace off EFS entirely. Is it fine to revoke Anthropic's access to the bucket the same afternoon?**

Hold off. Under Enterprise Frontier Safeguards (EFS, in beta), moving a workspace off EFS doesn't take effect right away, and neither does moving it to a different customer-owned bucket. Keep the old bucket, and keep Anthropic's access to it.

For a move between two Amazon S3 buckets made in one Claude Console save or one Admin API request, new Sealed Safety Data can still go to the old bucket for a while. That kind of move doesn't by itself send new data to Anthropic-managed storage. Detaching the old bucket first is riskier, since new Sealed Safety Data can then go to Anthropic-managed storage.